Universal, Self-contained and Graceful are the first three Distribution Design principles in the marketplace guidance (`marketplace-considerations.md`) of the plugin-dev plugin's command-development skill. For a Claude Code slash command distributed through a marketplace, universal means that it works across platforms and environments. Self-contained means that it has minimal dependencies and clear requirements. Graceful means that it degrades gracefully when features are unavailable.